**Worked example: an illustrator maps the loops**

Suppose an illustrator, Tomás, is taking Claude Academy's AI Fluency for Creative Work course and reaches "Now find your own loops", Part II of the exercises in "The 4D Framework" lesson. The exercise accepts a collaboration with an AI system, with a human (an editor, printer, contractor or co-writer, for instance), or one of each. Tomás chooses one of each: a printer who produced his posters, and an AI system that he used for caption drafts.

He starts from the Two Nested Loops of Anthropic's 4D Framework. Description and Discernment form the inner loop inside the work, while Delegation and Diligence form the outer loop around it. His answers to the four questions follow.

*Where does the inner loop run, and where does it break down?* "I brief the printer, check proofs, and ask for changes. With the AI system I often accept the first caption, so refining stops early."

*Where does the outer loop operate?* This question concerns what gets handed over, what stays yours, and the responsibilities you carry when the work goes into the world. "I hand over printing and caption drafts. The drawing stays mine, and I answer for the poster once it is on sale."

*How do the loops interact?* "After several weak rounds of captions, I took the final wording back, so evaluating results changed a handover decision."

*What did the human do that I had to do myself?* "The printer questioned my brief. In the caption work, I checked the brief on my own."